**Our internal notes still list Claude's inference hooks as beta, and my team lead holds off on beta features. We're on Claude Enterprise. Are the notes current?**

They are out of date. Inference hooks left beta for Claude Enterprise organizations on October 20, 2026. Since your organization is on Claude Enterprise, the beta label no longer applies, and a team rule against beta features no longer covers inference hooks.

When you correct the notes, record the organization type along with the date. The change in status was announced specifically for Claude Enterprise organizations, so a note that reads "out of beta for Claude Enterprise organizations since October 20, 2026" is the accurate version.